`roles/claude.admin`, granted on the Google Cloud project, is the only one of the three predefined IAM roles in Claude Models on Google Cloud (Anthropic managed) that lets a person open the Claude Console. Neither `roles/claude.viewer` nor `roles/claude.user` does so. Access to the Claude Console for this offering is controlled by Google Cloud IAM.